The web developer for a trade magazine, Kwame, gets a request from his editor: keep the publication's site out of Claude's web search while leaving it open to human readers. The site mixes articles, photographs and video interviews. Taking the content down or putting it behind a password would defeat the point of publishing it.

Disallowing Anthropic's bots is the option suited to this. It is one of the ways a site owner can block a website from Claude web search, and it applies to all content types, so it covers the magazine's text as well as its media. That breadth separates it from blocking media files against search partners' bots with robots.txt rules, which applies to images and video. Anthropic publishes instructions for disallowing its bots, and Kwame should follow those when configuring the site.